A user who needs to cite sources might see Claude suggest a research database plugin during a chat, since Claude can propose plugins, its connections to apps and tools, right when they are useful. New users often have to open an account with the product first. Since December 16, 2026, they can create that account on supported plugins using their Claude account, through Anthropic's beta feature Sign in with Claude.